Restoring a database backup becomes the path forward when a redeploy of an old self-hosted Claude Managed Agents release can't continue. The remaining redeploy steps are skipped, and a Kubernetes operator first waits until Helm reports failure. A restore loses everything written since the backup started. The trigger to look for, in the Kubernetes migration log or in `docker compose logs` on Docker Compose, is the message `cannot downgrade`.